conversation-analyzer is an agent included in Hookify, a plugin in the Claude marketplace for creating custom behavioral guardrails. It is used to analyze conversation transcripts and find behaviors worth preventing with hooks, which are steps that run at set moments such as before a tool call. One typical trigger for the agent is the `/hookify` command being invoked without arguments.